Some code in a v1 MCP TypeScript server cannot be converted safely by the automated migration, and a developer needs a way to find it. In the migration sequence given by the Node/TypeScript MCP Server Implementation Guide (SDK v2) in the mcp-builder skill, two commands come after the codemod:

```bash
npx @modelcontextprotocol/codemod@latest v1-to-v2 .
grep -rn '@mcp-codemod-error' .
npx tsc --noEmit
```

The second line lists the leftover spots by searching the project for the string `@mcp-codemod-error`, and the third line, `npx tsc --noEmit`, closes the sequence.